# Design note: who can approve a tool call in the Managed Agents reference loop

In Claude Managed Agents, a custom tool call whose `evaluated_permission` is `ask` waits for a `user.tool_confirmation` event with a `result` of `allow` or `deny`. This note describes how the Python reference custom tool loop, the restartable client loop built on the `anthropic` SDK, decides which confirmation counts.

**Rule.** The first processed `user.tool_confirmation` for a call is the decision, regardless of its sender. A confirmation that is merely queued does not count yet, since the server can still drop it.

**Why it suits the loop.** The loop's per-call state comes from the session's events, and that is how it reconnects or restarts. An approval sent by an earlier run of the process is therefore honored, and a second client can approve as well. When an allow arrives while a prompt is still open, the prompt ends.

**Risk.** Because the sender is not considered, a script can approve its own call. It needs only the use of one of three things: an API key, a Claude API access token, or a self-hosted worker's cloud credentials.

**Primary control.** Keep all three kinds of credential where the script cannot reach them.

**Fallback control.** Where that isolation isn't possible, the client keeps its own record of approvals. It writes down the user's answer before sending the confirmation, and it executes an `ask` call only when the record says allow. An allow in the session's events is then not enough on its own to run the tool.